An agent on the Claude API returns tool results with a cache breakpoint on them, and the reasoning that Claude produced before the tool call goes into the prompt cache along with the rest of the history. Caching happens at the moment that request with the tool results is sent. The reasoning is covered because it sits ahead of the breakpoint. Marking the reasoning directly is not possible, since a thinking block can't have `cache_control`.